**I planned to script everything through the Admin API: create tags, create projects, archive old codes. Will that work for Claude Enterprise?**

Only some tag work can be scripted. With a key that has the `read:project_tags` and `write:project_tags` scopes, the Admin API (in beta) does three things: it lists your organization's tags, adds values to a tag's list, and sets a project's tags. All three items in your plan fall outside that, because the API can't create tags, archive values, or create projects. A tag such as `cost_code` is first created in Claude by a Primary Owner, an Owner, or a custom role with Owner access or Tags set to "Can manage". Your script can then add values like `CC-1042` and assign them to existing projects.